Pass criteria for the last run of a cost-reduction search are fixed before the run starts. For a Claude-powered app, the joint confirm of model, prompt and effort must show three things: quality close enough to the incumbent's, a cost lower by more than a stated margin, and evidence of the mechanism that was predicted, such as fewer tool calls after an edit that removes duplicate lookups. These criteria are the adoption gates: quality band, cost margin and mechanism.